**Design note: cross-session memory for a research agent**

*Goal.* The agent should resume work after its context resets, without rediscovering earlier findings.

*Approach.* We use structured note-taking through the memory tool on the Claude API. The agent regularly writes notes that persist outside the context window and pulls them back in when needed. Progress and critical context that would otherwise be lost over dozens of tool calls, or across a reset, are kept this way. A reset can be a new session or the point after compaction, when the conversation has been replaced by a summary. In either case the agent reads its own notes and continues.

*API details.* The tool's identifier is `memory_20250818`. It is standalone and needs no beta header. No token threshold activates it. The model decides when to use memory, and each use arrives as a tool call.

*Our responsibilities.* The developer implements the storage backend, which means that we decide what is stored and how long it is kept. Our client has to handle six commands:

- `view`
- `create`
- `str_replace`
- `insert`
- `delete`
- `rename`

*Guidance.* The default behavior is sufficient for a first version, but the usefulness of what ends up in memory depends on the direction we give the agent. For a comparative review of model organisms, we will ask for notes organized by lifespan, genetic tractability and translational relevance. If we also enable compaction, the same principle applies there, since summary quality likewise depends on developer guidance.